# Troubleshooting: a Claude Enterprise member's raised spend limit reverts, or never does

**Background.** Under an organization's auto-approval setting, a member's spend limit increase request can be approved automatically. In the Claude API such a request has a `resolution` of type `auto_approval`. The member's per-user limit for the request's `period` goes up by a fixed amount, reported as `increase_amount`, for the rest of that period, and the resulting limit is reported as `amount`. Both are integer strings in the minor unit of the resolution's `currency`.

**Symptom: the higher limit dropped back.** This is the designed behavior. An automatic approval sets the read-only `auto_raise` field on the limit, and Anthropic reverts the limit some time after that raise's `expires_at`. The revert is not promised for the exact moment of expiry.

**Symptom: an admin re-saved the raised amount and it still reverted.** Writing the same amount leaves the raise in place, along with its revert.

**Symptom: the limit never reverted.** Check whether someone set a different amount before the revert, through the API or in claude.ai. That write ends the raise for good: `auto_raise` turns `null` and no revert follows, even if the raised amount is written again later. An automatic approval in a later period can still start a new raise on that limit.

**Symptom: `auto_raise` is `null` in the request's `spend_summary`.** This per-member report row mirrors the `auto_raise` of the limit named by `spend_limit_id`. It has a value only when the row's `source` is the member's own per-user limit (type `user`) and that limit carries a raise. Only a Claude Enterprise member's per-user limit can carry one, so other limits always show `null`.